**`toolset_name` when browser and computer tools coexist**

`toolset_name` appears on the `tool_use` blocks of Claude's toolsets and identifies which one a call belongs to; computer actions carry `"toolset_name": "computer"`. It becomes decisive once the browser use tool, meant for tasks that stay inside webpages, is declared in the same request as the computer use tool. Member names like `screenshot` and `key` exist in both, so the name alone can't route the call. The two toolsets operate independently, and each one has its own coordinate frame.